**Pinning dependencies today. What's the lowest SDK release where the built-in runner respects permission outcomes on Claude Managed Agents custom tools?**

Set these as your floors:

| SDK | Minimum version |
| --- | --- |
| Python | 2.16.0 |
| TypeScript | 1.16.0 |
| Go | 2.17.0 |

From those versions on, both tool runners and environment workers act on each custom tool call's `evaluated_permission` outcome (`allow`, `ask` or `deny`) for you. Older tool runners and environment workers can run denied calls, so update before you set a permission policy on a custom tool. One duty stays with your code at any version: when a call evaluates to `ask`, your application sends the confirmation. Permission policies are in beta on every model.